A résumé review service wraps every Claude call in a stopwatch and writes the elapsed time to a text file. The rest of the .NET application already uses OpenTelemetry, so those timings are the one thing missing from its traces.

The Anthropic C# SDK can report to OpenTelemetry itself. The application adds the SDK's sources to its OpenTelemetry tracer provider with this call:

```csharp
AddSource("com.anthropic.sdk.csharp*")
```

The string must be copied exactly, including the `*` at the end. Once the sources are registered, the SDK emits a span, OpenTelemetry's record of one operation, for each request that it sends.

The registration is made on the application's tracer provider, and the spans depend on it. From there, they can be sent to the team's observability platform, and the home-made stopwatch file can be retired.